**A weather dashboard that fetches cities one by one**

*New developer:* Claude asked for the weather in four cities in a single response. My Python code does `for call in calls: run(call)`. Am I getting the speed benefit?

*Answer:* No. Several independent tool calls in one response is called parallel tool use on the Claude API, and your loop still runs them back to back. Run them concurrently, here with your own async `run` function:

```python
results = await asyncio.gather(*(run(call) for call in calls))
```

Then send all four results in one user message, placed before any text, and confirm that nothing in your code disables parallel calls. The wait shrinks only when all of that holds. Weather reads are independent, but tools with side effects or a required order may need to remain sequential.